Suppose a self-hosted Claude Managed Agents server refuses a setting that you copied from the self-hosted documentation pages. In that case, upgrade the server. A different need is learning what the frequently used setting keys do, and the release archive includes an annotated example for that purpose. It lives in the archive's top directory under the name `cma-server.example.yaml` and covers the common keys.